**Q: New to Claude Science. What languages can it run, and whose machine does the code execute on?**

Claude writes and runs three kinds of code with Claude Science: Python, R, and shell commands.

By default, that code runs in Anthropic's cloud. The alternative is your own compute, which means either your computer or a server, lab machine, or cluster that you connect.

R in the cloud has a prerequisite. You need to turn on **Use the internet while making files**, which some accounts label **Allow network egress**. On Team and Enterprise plans, an Owner controls that setting.